`auth.claude.com`, the host behind the Sign in with Claude beta on Claude Platform, is not covered by any SDK. A back end calls it directly over HTTP. Anthropic's Python example needs two libraries: `httpx` for the requests, and `authlib` for `create_s256_code_challenge`, which computes the PKCE (Proof Key for Code Exchange) code challenge.

```python
# Needs httpx and authlib
import httpx
from authlib.oauth2.rfc7636 import create_s256_code_challenge

AUTH = "https://auth.claude.com"
```